`inputSchema` and `run` are two of the four fields of a `betaZodTool`, the TypeScript tool definition used by the Claude Managed Agents (beta) session tool runner. `inputSchema` is a Zod schema for the tool's input, and `run` is an async function that returns the result. The remaining fields are `name`, which matches the tool's name on the agent, and `description`.

```typescript
import { betaZodTool } from "@anthropic-ai/sdk/helpers/beta/zod";
import { z } from "zod/v4";

const runTests = betaZodTool({
  name: "run_tests",
  description: "Run the test suite",
  inputSchema: z.object({ test_path: z.string() }),
  run: async () => "All 42 tests passed.",
});
```